An in-house lawyer at a logistics company wants a chart for a pleaded count and needs a record of where the element list came from. The claim-chart skill in Anthropic's claude-for-legal repository (Litigation Counsel plugin) sets out four steps in its element templates file. Claude first picks the template that matches the pleaded count. It then asks the user: "Does your jurisdiction's pattern instruction add, drop, or reword any of these?" If she says yes, the list is edited before mapping begins. Finally, the chart's `_elements` sheet records the template used, the pattern instruction or statute consulted, and any jurisdiction-specific modifications. The check exists because the templates are only a baseline, and the local pattern jury instruction or governing statute controls.